tres-wallets-upload, a skill in the TRES Finance plugin for Claude Code, guides Claude through a defined flow for onboarding wallets into Tres Finance. It begins with wallet type selection and input collection, then runs validation and shows a preview with an editable HTML table. For exchange accounts only, it next collects exchange credentials. The last two stages are user confirmation and batch creation via the TRES MCP API.